The cold-start-interview skill of the employment-legal plugin, in Anthropic's claude-for-legal repository, asks users to pick their practice setting from five options: solo or small firm (no hierarchy), midsize or large firm, in-house, government/legal aid/clinic, or a practice that fits none of these. The answer feeds the escalation framing of every skill in the plugin. In-house users get "loop in GC" (general counsel), solo and small-firm users get "call outside counsel", and clinic users get "route to supervising attorney".